When a platform serves Claude to a party it has no direct agreement with, that party must be treated as a customer without Enterprise Frontier Safeguards (EFS). For customers who do hold a direct agreement, the order of checks matters: any criteria that Anthropic approved for the platform in writing come before Anthropic's eligibility list is consulted. These rules open the EFS eligibility check, the first step of standard onboarding.